`anthropic-beta: admin-user-sign-out-2026-10-08` is the beta header that the Claude Admin API's sign-out endpoint for Claude Enterprise demands on each call. Omitting it produces a 400 whose message states the expected value. Users of the SDK or the `ant` CLI (command-line tool) get the header added for them. Where an installed SDK or CLI version has no sign-out support, the request can go over plain HTTP with the header set, alongside the Admin API key and the `anthropic-version` header:

```
POST https://api.anthropic.com/v1/organizations/users/user_01AbCdEfGhIjKlMnOpQrSt/sign_out
anthropic-beta: admin-user-sign-out-2026-10-08
```